**Auditing an unfixed agent in production without hurting users**

An agent that trims old tool results edits its history, and on Claude API models with preserved thinking that invalidates later thinking blocks. Putting `drop_block` or `error` into production code to see the damage would cause it: every currently broken conversation would immediately lose reasoning or fail. The safer audit sends only the check's header, leaves that field unset, and logs `thinking_mismatch_allowed` entries, which expose edits without changing what the model receives. It does not avoid the 400 on the 5.6 models, Claude Fable 5.2, Claude Mythos 5.2 or (Claude API, Vertex, Foundry) Claude Mythos 5.1.